**When the model does only what was requested**

A response that covers the request and adds nothing extra is typical of Claude Sonnet 5 running at `low` or `medium` effort. Latency and cost both gain from the narrow scope, though a task of moderate complexity may get too little thinking at `low`. The cause is how strictly Claude Sonnet 5 respects the levels of the effort parameter, particularly the lower ones.